A logging wrapper around Claude API calls in PHP can record the error type of each failure in a few lines. It places the request in `try`, catches the Anthropic PHP SDK's `\Anthropic\Core\Exceptions\APIStatusException`, and reads a string like `"overloaded_error"` from it. The access uses the nullsafe operator rather than a plain arrow between `type` and `value`, giving `$e->type?->value`.

```php
try {
    $message = $client->messages->create(
        model: 'claude-opus-5-6',
        maxTokens: 16000,
        messages: [['role' => 'user', 'content' => 'Hello']],
    );
} catch (\Anthropic\Core\Exceptions\APIStatusException $e) {
    echo "Error type: " . $e->type?->value . "\n";
}
```